Loading into a second database is how a self-hosted Claude Managed Agents restore keeps a failed load from harming the current database. First stop your clients and any workers that you started yourself. Then load the backup into a database whose name ends in `_restored`. Any PostgreSQL role can connect to a new database and read its live session text, so if the current database restricts `CONNECT` or has default privileges, repeat those settings right after creating the second one.